**I assumed the guided demo in the Claude Agent SDK workshop would be four little sample apps, one per feature. Is that how it works?**

No. The guided demo in `01-guided-demo/` of anthropics/agent-sdk-workshop is one agent with three boolean toggles. You turn on a single switch, run the agent again, and look at what changed, which is how you learn the Python SDK's primitives.

All four stages share one task: producing a company briefing. Since the question stays the same at every stage, the answer improves visibly as each capability is added. The designers chose this over four unrelated toy demos because attendees feel each capability land when they can compare results on an identical request.